**Q: Can Claude actually look up clinical trials, or does it just answer from memory?**

It can look them up once you add the ClinicalTrials.gov connector. This is a remote connector that gives Claude access to ClinicalTrials.gov API v2, so Claude can search trials, analyze endpoints and support clinical, regulatory and patient-supporting research workflows.

The registry behind it is ClinicalTrials.gov, the world's largest clinical trial registry. The National Library of Medicine (NLM) at the National Institutes of Health (NIH) manages it, and it holds over 500,000 registered trials across 221 countries and territories. The integration depends on Claude's ability to use remote connectors.